What tool search reduces on Claude Platform is the set of tool definitions, the schemas describing each tool, that get loaded into Claude's context upfront. The feature lets Claude discover tools on demand. It fits an agent that meets two conditions together: the agent has many tools, meaning 10 or more, and most of those tools aren't needed on every turn.